Shells treat unquoted square brackets as a glob pattern, which matters when testing a Claude Managed Agents stream URL from a terminal. Two fixes work: quoting the entire URL, or writing `%5B%5D` in place of `[]`. The parameter affected is the live-preview opt-in `event_deltas[]`, which asks for assistant text incrementally. Here the path and query are shown quoted:

```
"/v1/sessions/{id}/events/stream?event_deltas[]=agent.message"
```